**Reading the line `anthropic-beta: BETA_FEATURE_NAME`**

This header line opts a raw HTTP request to the Claude API into a beta, meaning an experimental feature that is not yet part of the standard API. `BETA_FEATURE_NAME` is a placeholder. The real value is the exact name stated in the documentation of the feature being enabled. In a request to the messages endpoint it looks like this:

```http
POST /v1/messages
Authorization: Bearer YOUR_API_KEY
anthropic-version: 2026-10-21
anthropic-beta: BETA_FEATURE_NAME
content-type: application/json
```

Betas are experimental and may change with notice, be deprecated or be removed.